# Walkthrough: one session from start to teardown (Claude Managed Agents, Java SDK)

A team runs a short trial of a GitHub agent on Claude Managed Agents (beta) with the Anthropic Java SDK. Three objects were created during setup: `agent`, `environment`, and `vault`, a store that holds the credentials for the agent's MCP server.

**Step 1: confirm the environment.** The team can list all environments or fetch the one they intend to use.

```java
var environments = client.beta().environments().list();
var env = client.beta().environments().retrieve(environment.id());
```

**Step 2: open the session.** The typed agent reference names the agent by ID and by version. `addVaultId` attaches the vault, and a session can attach one or more vaults.

```java
var session = client.beta().sessions().create(SessionCreateParams.builder()
    .agent(BetaManagedAgentsAgentParams.builder()
        .id(agent.id())
        .version(agent.version())
        .build())
    .environmentId(environment.id())
    .asyncTools(BetaManagedAgentsSessionAsyncToolsEnabledParams.builder().build())
    .addVaultId(vault.id())
    .build());
```

**Step 3: wind down while work continues.** The trial ends, but the session still has work to do. Deleting the environment is not possible yet, because deletion requires that no session reference it. Archiving fits: the environment becomes read-only and the existing session continues.

```java
client.beta().environments().archive(environment.id());
```

**Step 4: remove the finished session.**

```java
client.beta().sessions().delete(session.id());
```

Had no session referenced the environment at step 3, the team could have removed it outright with `client.beta().environments().delete(environment.id())`.